An indie game developer has a finished vertical trailer with a voiceover. He likes the TikTok look for on-screen text but wants another typeface, a cyan accent and two words showing at a time.

The QuickDesign CLI handles this with `quickdesign video subtitle`, documented in the quickdesign skill of the anthropics/claude-plugins-community repository. The basic form is:

```bash
quickdesign video subtitle ./final.mp4 -o ./final-subbed.mp4 --wait
```

The `--style <preset>` flag selects a baseline style, and any explicit flag overrides a single field of that baseline. The developer keeps the `tiktok` preset and changes only three things:

```bash
quickdesign video subtitle ./final.mp4 \
  --style tiktok \
  --font Poppins \
  --highlight-color cyan \
  --words-per-line 2 \
  -o ./final-custom.mp4 --wait
```

The fields he does not name, such as size and position, stay as the preset defines them.